**Q: Does Decagon see its AI agents staying in customer support, or does it have plans beyond that?**

Decagon, which builds customer support agents on Claude, sees AI-powered support as the start of a broader change in customer experience, according to Anthropic's case study on the company. Beyond basic support, it envisions AI agents that proactively guide customers to success, educate prospects, handle sales qualification, and accelerate onboarding. These are stated as a vision rather than as delivered results. CTO and co-founder Ashwin Sreenivas explained the reasoning: Decagon's business is understanding how organizations want to interface with their customers, and "Once we understand that core DNA, we can help scale it across every touchpoint."